**Q: I'm planning a few Claude widgets for Android: local weather, fitness stats, something with Zapier. What's off limits?**

Custom widgets in Claude for Android (beta on Pro, Max, and Ultra) can't use:

- Most finance, health, or fitness apps. That kind of information can still reach a widget through a connector you add yourself, a website, an email, or text you type or share.
- Zapier, Square, and Amazon Selling Partner.
- Claude Docs (Google Sheets works), Claude Data, and the connector that starts Claude Code sessions.
- Sites that need a key.
- Your location.

So Zapier is out, and most fitness apps are too. For anything local, such as weather, tell Claude the city instead.